**Guests block cross-channel reading**

The presence of guests in the Slack channel or group DM where a request is made stops Claude from reading other channels for that request. Without guests, asking from a public channel, private channel, or group DM lets Claude read any other public channel that it belongs to, and a one-to-one DM with Claude allows it too. The check concerns the place where you ask. That is the read rule for Claude Tag sessions reaching beyond their own conversation.